Nadia maintains a coding agent that saves notes every day, yet the last-changed time she pulls into Terraform has not moved in weeks. She worries that nothing is being saved.

The timestamp can't tell her that. In the `anthropic_beta_memory_stores` data source of the Anthropic Terraform provider (public beta), each memory store's `updated_at` is the RFC 3339 time the store was last changed. Changing the store's `name`, `description` or `metadata` updates it, and so does archiving the store. Changes to the memories inside the store do not.

```hcl
data "anthropic_beta_memory_stores" "all" {}

output "last_changed" {
  value = { for s in data.anthropic_beta_memory_stores.all.items : s.name => s.updated_at }
}
```

An old `updated_at` tells Nadia only that nobody has changed those three fields or archived the store lately. It is no evidence that the agent stopped writing memories.